Adding a destination in the Claude Console, or adding one with the Admin API, is how OpenTelemetry traces from the Claude API get set up. Whoever does it needs Admin permission. The option configured this way is named API tracing. A team that wants it alongside Anthropic SDK tracing completes both setups, and Admin permission is needed for that combination too.